# Troubleshooting: surprising results from List Workspace Rate Limits

These entries cover the Claude API's beta endpoint `GET /v1/organizations/workspaces/{workspace_id}/rate_limits`, which reports a workspace's rate limits per group.

**Groups or limiter types seem to be missing.** The request probably left out `include_inherited`, which defaults to `false`. In that mode the endpoint lists only groups and limiter types for which the workspace has stored its own value, known as a workspace-level override. Add `include_inherited=true` to the query string. The response then covers every group with organization-level limits that is visible to the workspace, including those with no override, and it lists inherited values alongside the overrides.

**`org_limit` is `null`.** Each limit carries `org_limit` as a reference: the organization-level value for the same limiter type. A `null` there means that the organization has no limit configured for that limiter type. Code that compares a workspace's `value` with `org_limit` has to handle this case.

**`models` is `null`.** The `models` field names the models, aliases included, that an entry's limits apply to. It is populated for model groups only, so any entry whose `group.type` is something other than `"model_group"` returns `null`.

**Two workspaces show different `models` lists.** This is expected. The list covers the models that the queried workspace has access to, and access can vary from one workspace to another. A script that compares workspaces should not assume that their `models` arrays match.